**The handle returned by `$.ui.mount`: keys and timing**

The handle that `$.ui.mount` returns in a Claude Code mod test has methods that address drawn elements by `key`, the identifier that the mod gave each element. Every method resolves after the mod's handler has finished. An awaited call can therefore be followed on the very next line by an assertion about its result. In this TypeScript snippet, `ui` is the handle.

```typescript
await ui.press({ key: 'tab-two' })
expect(await ui.find({ type: 'Text', text: /^Count: \d+$/ })).toBeDefined()
```